Plans changed at an online tutoring marketplace. The original idea was to let the installer generate certificates for the connection from claude.ai to a lesson-planning server, so an Owner created a token for it. The team has now decided to issue certificates itself, and the token still exists.

That token is the setup token of a Claude Enterprise MCP tunnel. The setup component uses it to add a certificate authority (CA) to the tunnel through the tunnel certificate API, which is in beta. When a tunnel already has a setup token and the install uses "Your own CA" or "Your own server certificate", two things come before any certificate work:

1. Revoke the setup token.
2. Check the tunnel's CAs.

After that, the engineer sets up the certificates for the chosen option and skips the revocation step when it comes up later in the install.